A localization engineer named Tomás keeps an old installation of Claude Code on his laptop. Last week Claude produced a table of several thousand translation strings, and now, when he reopens that session, the terminal stalls for a while before he can type.

His version number is the thing to check. Before v2.1.208, Claude Code rendered every row of a Markdown table. Resuming a session that contained a very large table could therefore stall while the whole table was rendered again.

From v2.1.208 on, a Markdown table with more than 200 rows shows only its first 200 rows, followed by a `… N more rows not shown` line. The full table remains in the conversation, and `/copy` still copies all of it. Updating to v2.1.208 or later gives Tomás the capped display.